**Q: I assumed `/claude-api latency-optimize` was self-contained and would handle everything itself. Does it connect to other workflows in the Claude API skill?**

It isn't closed off. `latency-optimize`, the Claude API skill workflow for shortening the time per completed task, can hand over to four related workflows: `build-eval`, `prompt-audit`, `hillclimb` and `preserved-thinking-migration`.

Evals are one area where the connection matters. The latency workflow won't call a change a win until your project's eval shows that quality held and a measurement shows that the wait fell. Without an eval, changes remain proposals and timings carry the label "quality not checked".

Agreeing to a handover only starts the other workflow. Its own sign-offs and any billed runs still need a separate yes from you.